**Q: The zip that Claude Desktop exports is encrypted, right? I figured I could leave it on a shared drive after my move to the new PC.**

No, it is not encrypted. When Claude Desktop connected to Claude for Government exports your data for a move to another computer, the zip file has no encryption, and it can carry your conversations, their files, and Claude's memory. Keep it private.

Get it onto the new PC only by a method your organization allows. Once you no longer need the file, delete every copy of it, including any you made along the way while transferring it, rather than leaving one behind on a drive.